`skipAuth` on the Bedrock client of `@anthropic-ai/bedrock-sdk` bypasses local auth requirements. Anthropic added it to the TypeScript Bedrock SDK in version 0.22.0, released on 2025-05-15. A separate authentication change came later in version 0.27.0, dated 2026-04-01, which added support for API keys in the Bedrock SDK.